A recruiter at a design agency likes the idea of reusing her onboarding request in Claude, with one worry. She wants an editable draft that the hiring manager can look over, and she does not want meeting invites or welcome notes going out along the way.

A skill, a saved set of instructions for one task, can state both the output and the limits. The last step of the example `/first-week-plan` skill in Claude Academy's HR tutorial reads: "Create the plan as a doc. Do not send invitations or messages."

She sets the limit when creating the skill, by ending her message to Claude with "It should not send invitations or messages." The plan comes back as a doc, and other people can't open it until she shares it. With Claude Docs she clicks Share, adds the hiring manager, and gives edit access.